A chief technology officer hears that another company lets an AI model do its hardest coding and asks the obvious question: does a person still look at the code before customers get it? At Base44, a vibe-coding platform, people did. As described in Anthropic's July 15, 2026 customer story, the work was split in two. Claude Fable 5 executed complex tasks, such as rebuilding the system prompt and setting up native mobile app building. The team of Yoav Orlev, Base44's Head of Product, reviewed, tested, and approved the code before shipping it. This arrangement replaced an earlier one in which that type of work had to wait for Base44's top three engineers or a specialist to free up.